**Which geos a new Claude API Workspace gets when none are specified**

A Workspace created with only a name stores its data in the `"us"` geo, permits every inference geo, and applies `"global"` to requests that name no inference geo. In field terms, that is `workspace_geo: "us"`, `allowed_inference_geos: "unrestricted"` and `default_inference_geo: "global"`. These values take effect because the request to the beta Create Workspace endpoint (`POST /v1/organizations/workspaces`) left out the `data_residency` object.

```json
{
  "name": "Prototype"
}
```